An assistant message and tool result can vanish from a TypeScript tool loop right after your code changes the runner's state. This is intended in the beta Claude SDK tool runner: the iteration's message and result are dropped, and the following request carries exactly the state you set. Two methods trigger it when called in the loop, `pushMessages()` and `setMessagesParams()`. To read the current request parameters, use `runner.params`.

```typescript
for await (const message of runner) {
  console.log(message.stop_reason, runner.params.max_tokens);
}
```